**Telling the Claude API which memory store to archive**

An ID beginning with `memstore_` identifies a memory store, the Claude API's workspace-scoped container for agent memories. To archive a particular store, a caller places that ID in the URL between `/v1/memory_stores/` and `/archive` and sends a POST. That slot is the string path parameter `memory_store_id`, and the beta Archive a Memory Store endpoint has no other path parameter. Pick the ID carefully, because an archive can't be undone.